# How to prepare an Entra tenant for the remote Microsoft 365 connector (Claude Desktop on 3P)

The remote Microsoft 365 connector is hosted by Anthropic, and setting it up for Claude Desktop on 3P requires a Global Administrator or Cloud Application Administrator in the Microsoft Entra tenant. There are four steps: consent to Anthropic's connector app, register a desktop client app, send Anthropic the tenant and client IDs for allowlisting, and configure Claude Desktop. The first two are covered here.

## Consent to the connector app

Copy the Directory (tenant) ID from **Entra admin center → Overview**, put it in place of `YOUR_TENANT_ID`, and open this URL:

```text
https://login.microsoftonline.com/YOUR_TENANT_ID/adminconsent?client_id=07c030f6-5743-41b7-ba00-0a6e85f37c17
```

Review the permissions and select **Accept**. You do this once for the organization. It creates a service principal for Anthropic's multi-tenant app in your tenant, and no secret is exchanged. Accepting also approves the listed write permissions for every user, so revoke those scopes before deployment if you want read-only or limited write access. FedRAMP and GovCloud deployments use a different app ID in this URL, supplied by your Anthropic representative.

## Register the desktop client app

Claude Desktop signs in as a public client that uses PKCE (Proof Key for Code Exchange) and needs no secret.

1. Open **Entra admin center → App registrations → New registration** and name the app `Claude Desktop`, or another name you prefer.
2. Set **Supported account types** to *Accounts in this organizational directory only*.
3. Add a **Redirect URI** of platform *Mobile and desktop applications* with the value `http://127.0.0.1/callback`.
4. Select **Register** and note the **Application (client) ID** and **Directory (tenant) ID**.
5. Go to **API permissions → Add a permission → APIs my organization uses** and search for `Anthropic`, or paste the connector app ID.
6. Select **Delegated permissions → access_as_user**, then **Add permissions**.
7. Select **Grant admin consent** for your organization.